Late one evening, the maker of a wedding-speech drafting tool is asking Claude Sonnet 5 on claude.ai to recite whatever standing instructions it was given. He likes the way the chat reads and wants to study those instructions before writing his own, but he has no means of checking whether the text he coaxes out is complete or accurate.

He can skip the interrogation, because Anthropic publishes the text. The standing instructions are called a system prompt, and the one that Claude Sonnet 5 uses on claude.ai and the Claude apps appears under the release notes of the Claude Platform docs, at https://platform.claude.com/docs/en/release-notes/system-prompts/claude-sonnet-5. Opening that address gives him the published prompt to read as a reference. It applies to this model on those surfaces: Claude Sonnet 5, on claude.ai and in the Claude apps.